**How much do I have to build myself to run a self-hosted Claude Managed Agents environment on Google Cloud? I was budgeting an afternoon with the TypeScript or Go helper.**

Your plan needs to include writing the worker. On Claude Models on Google Cloud (Anthropic managed), self-hosted environments are supported, yet none of the pre-built workers run there. That rules out the Python, TypeScript and Go SDK helpers as well as `ant beta:worker`. Your own worker has to call the Environments Work endpoints directly; their reference is at `https://platform.claude.com/docs/en/api/beta/environments/work.md`.

Check your design for memory as well. Sessions on self-hosted environments on this platform don't support memory stores, while sessions on `cloud` environments there attach them in the normal way.